**`<iframe>` and `<img>`: the two containers for model-written markup**

`<iframe>` and `<img>` divide the job of showing model-written markup on custom eval and hillclimb pages in the `claude-api` skill. HTML from the model goes only into an `<iframe>`, inside its `srcdoc`, escaped as any attribute value would be, and the frame's `sandbox` attribute holds no `allow-` flags. SVG from the model goes only into an `<img>`.

```html
<iframe sandbox srcdoc="&lt;h1&gt;Model output&lt;/h1&gt;"></iframe>
<img src="data:image/svg+xml;base64,...">
```